**A notes reader with the run of the whole disk**

A doctoral student installed a third-party helper so his AI assistant can read his thesis drafts. He pointed it at his home folder because that was quickest, and it runs directly under his account.

The helper is a local Model Context Protocol (MCP) server. Third-party servers should run isolated in a container, sandbox or VM rather than as bare processes, with filesystem access limited to specific directories, read-only where possible. He can run it in a Docker or Podman container with only the thesis directory mounted read-only; the stdio transport works unchanged.

Narrowing the directory in the server's configuration alone is not enforcement. Configuration-level allowlists are cooperative boundaries: a well-behaved server respects them, but nothing in the protocol stops a malicious or compromised one from reading whatever the process can reach. Enforcement comes from the isolation layer.